Memory stores can be mounted by a self-hosted Claude Managed Agents worker (beta) only when the worker has the work item's per-session secret. A worker polling through `run()` (Go `Run()`) holds it from the start. A webhook handler differs, because it claims every item on its own and then calls `handle_item()`, `handleItem()`, or `HandleItem()`. It has to pass the secret along in that call. Go names the argument `WorkSecret`, TypeScript `workSecret`, and Python `work_secret`, where `work` is the claimed item:

```python
await client.beta.environments.work.worker(workdir="/workspace").handle_item(
    work_id=work.id,
    environment_id=environment_id,
    session_id=work.data.id,
    environment_key=environment_key,
    # The per-session secret is what lets the worker mount the session's memory stores.
    work_secret=work.secret,
)
```